Dana leads a sales operations team and wrote a skill for analyzing CSV exports. It loads when she types "analyze this CSV," but her colleagues ask things like "what's going on with these numbers?" and the agent proceeds without it. She kept the summary modest because she didn't want to oversell.

Modesty works against her here. The guidance for Agent Skills is to lean toward being pushy in the `description` field of `SKILL.md`. That means spelling out the contexts in which the skill applies, and including the cases where a user never names the domain directly. For a CSV analysis skill, a suitable clause is "even if they don't explicitly mention 'CSV' or 'analysis.'" Dana can list the situations her colleagues actually bring, such as wanting a chart from a data file, and append that clause.